A business-school teaching assistant has her Anthropic login working and is about to download company filings for a class demonstration, but she wants to avoid being slowed or turned away by the regulator's site. The knowledge-wiki quickstart in anthropics/claude-quickstarts requires one more environment variable, whichever way she authenticated with Anthropic. It is `EDGAR_USER_AGENT`, set to her name and email because of SEC policy:

```bash
export EDGAR_USER_AGENT="your-name your-email"  # SEC policy
```

When the variable is missing, the quickstart's scripts send a placeholder contact instead. Its setup file, `skill.md`, warns that the SEC may throttle or refuse that placeholder. She exports the variable with her own details before fetching the filings.